**Q: No Learning Commons connector. Can `k12-lesson-plan-creation` still align a math lesson to standards?**

It still proceeds, with a caveat. The skill's math reference, in Anthropic's k12-teacher-skills repository, points Claude to "Step 2 — Ground in standards" in SKILL.md and describes two paths. If the Learning Commons Knowledge Graph is connected, Claude uses the Mathematics section of `references/learning-commons-kg.md`. If it is not connected, Claude proceeds from its best knowledge and adds the disclaimer footer to the lesson. The Knowledge Graph connector gives Claude access to academic standards across all 50 states and the progressions beneath them, and the repository's README says it is included for all teachers using Claude for Teachers.